**Q: I'm new to Claude Code. Should I have the advisor on for everything, even quick fixes?**

Quick fixes gain little from it. The advisor is a second, typically stronger model that Claude consults at key moments, and it fits long, multi-step tasks where most turns are routine but the quality of the plan determines the outcome. Good examples are large refactors, debugging sessions where an error keeps recurring, and tasks you want independently checked before Claude declares them done.

It adds less value on short tasks with little to plan, or on work where every turn needs the strongest model. For those, switch the main model with `/model`. The advisor is also deprecated and turns off in January 2027.